**Our cost estimator is a separate service with no idea who the customer is. It only counts tokens before we call Claude. Is that fine?**

It can give you the wrong number for conversations that use a `passthrough` user profile, the kind created for a company that buys API access from you. If the Messages requests carry that profile's `uprof_` ID and the token counting request carries none, or a different one, that is a switch of ID. After such a switch, the count can leave out the conversation's earlier thinking blocks.

Give the estimator the customer's ID and have it send the same header that the Messages requests use:

```text
anthropic-user-profile-id: uprof_011CZkZCu8hGbp5mYRQgUmz9
```